Residents of a mid-sized city report potholes, broken streetlights and burst water mains through a single web form. The form has a dropdown for the department, but people often pick the first option, and a clerk reassigns reports by hand. The city's developer wants the text of the report itself to determine the destination.

This is ticket routing, a type of classification task that Claude can perform through the Claude API. Claude analyzes the content of a ticket and classifies it into categories defined in advance. Those categories can be based on the issue type, the urgency, the expertise required, or other relevant factors. The developer might define categories by issue type, such as roads, lighting and water, or by urgency so that burst mains stand apart. The prompt contains the resident's text and lists the valid categories. Claude Haiku 5.5 (`claude-haiku-5-5`) suits this work.